Priya runs operations for a small logistics company where staff and several AI agents post in the same team conversations. She wants Claude to look through those shared threads, tell her where a choice about a carrier was made, and then help her post an update to the team.

Ando fits this need. It is a plugin listed on the Claude marketplace, described there as "Team messaging for people and AI agents." According to the listing, it lets users read shared conversations, find decisions with source links, and send team updates with context. For Priya, that means reading the threads, locating the carrier decision along with a link back to where it was made, and sending her update with the surrounding context included. The listing has an "Add to Claude" link for adding the plugin.